Some providers of Claude models do not support the server-side `fallbacks` parameter, which names a backup model for refused requests. On those providers the parameter is left out, and the Anthropic Ruby SDK performs the retry. The setup happens at client creation: the `middleware:` array receives an `Anthropic::BetaRefusalFallbackMiddleware` (beta), built from a list of `{model: ...}` hashes that use the provider's own model ID.

```ruby
# provider_model_id: the fallback model's ID on this provider
fallback = Anthropic::BetaRefusalFallbackMiddleware.new([{model: provider_model_id}])
client = Anthropic::Client.new(middleware: [fallback])
```